`BetaFileMetadata` is the object type in the `data` array that List Files (`GET /v1/files`) returns in the Claude API's beta Files API. Its `type` is always `"file"`, and `id` is a unique identifier whose format and length may change over time. `created_at` is an RFC 3339 datetime, `filename` is the original filename (1 to 500 characters), `mime_type` is 1 to 255 characters, and `size_bytes` is the size in bytes. An excerpt:

```json
{
  "id": "file_011CNha8iCJcU1wXNR6q4V8w",
  "created_at": "2025-04-15T18:37:24.100435Z",
  "filename": "document.pdf",
  "mime_type": "application/pdf",
  "size_bytes": 102400,
  "type": "file"
}
```